**"ALWAYS use this exact template structure" in Agent Skills**

"ALWAYS use this exact template structure" is the kind of firm wording that introduces a template when an Agent Skill on Claude Platform has strict output requirements, such as API responses or data formats. A template is an outline of the output, and the strict version also states what each section must contain:

````markdown
## Report structure

ALWAYS use this exact template structure:

```markdown
# [Analysis Title]

## Executive summary
[One-paragraph overview of key findings]

## Key findings
- Finding 1 with supporting data
- Finding 2 with supporting data
- Finding 3 with supporting data

## Recommendations
1. Specific actionable recommendation
2. Specific actionable recommendation
```
````